On his first week with a new team, a site reliability engineer has no clear picture of which machines and clusters his group is responsible for, or which faults they are permitted to inject. His company uses Steadybit, the chaos engineering platform, and the Steadybit connector lets Claude help him map the terrain. Claude can browse the environments, teams and services in his tenant. It can search targets, meaning hosts, containers, Kubernetes workloads and cloud resources, using Steadybit's query language, and then inspect the attributes of any target it finds. Claude can also show which chaos actions his teams are allowed to use, so he learns what exists and what he may test before designing anything.